**`browser_batch` time limit in Claude in Chrome**

`browser_batch` is a call in Claude in Chrome whose time allowance was raised in version 2.1.326 of Claude Code, Anthropic's agentic coding tool. A long `browser_batch` call now has 150 seconds to answer. The earlier allowance was 90 seconds, and the stated benefit of the increase is that fewer finished results are lost.